# Reading a Zod Input Schema in MCP TypeScript SDK v2, Line by Line

In v2 of the MCP TypeScript SDK, a tool declares its arguments through `inputSchema`, a Zod object schema. The mcp-builder skill's Node/TypeScript v2 guide illustrates it with a user search:

```typescript
const SearchInput = z.strictObject({
  query: z.string().min(2).max(200).describe("Text to match against user names and emails"),
  limit: z.number().int().min(1).max(100).default(20).describe("Maximum number of users to return"),
  offset: z.number().int().min(0).default(0).describe("Number of matches to skip, for pagination"),
  response_format: z.enum(ResponseFormat).default(ResponseFormat.MARKDOWN)
    .describe("'markdown' for readable text, 'json' for structured data")
});
```

*The wrapper.* `z.strictObject({...})` rejects unknown arguments; `z.object({...})` is the other accepted form. Either way the SDK puts the one schema to three uses: deriving the JSON Schema shown to clients, validating arguments ahead of the handler, and inferring the handler's argument types without an annotation.

*The `query` line.* A one-character query breaks `.min(2)`, so the handler is never invoked. The client receives an `isError: true` result such as `Input validation error: Invalid arguments for tool example_search_users: query: Too small: expected string to have >=2 characters`.

*The `limit` and `offset` lines.* A field with `.default()` may be omitted by the caller yet is always present in the handler's arguments. A caller who leaves both out produces `limit` 20 and `offset` 0.

*The `.describe()` calls.* Each string becomes that argument's JSON Schema `description`, and the model gets no other documentation for the argument.

*The Zod version.* The code is Zod 4, which replaced several Zod 3 APIs. `z.strictObject({...})` takes the place of `.strict()`, and `z.enum(MyTsEnum)` that of `z.nativeEnum`, as in the `response_format` line. Likewise `z.email()`, `z.url()` and `z.uuid()` supersede `z.string().email()` and similar.